`capabilities.async_tools.supported` is a value that the Models API returns for a model on the Claude API. It tells you whether that model supports async tools, the Messages API feature where a slow tool call gets a `"running"` result right away and its outcome later. Code can read it before sending a request. Claude Opus 4.8 and newer models support the feature, and reading this value is the way to check a newly released model.